A teaching assistant at a community college wrote a quiz app for online classes. When he opens it inside Zoom, he sees an empty rectangle, and the console shows nothing wrong.

The Zoom Apps SDK troubleshooting guide in the Zoom plugin, part of Anthropic's knowledge-work-plugins repository, gives one cause for this symptom. A Zoom App that shows a blank panel with no errors has a domain that is missing from the allowlist, the list of permitted domains kept in the app's Zoom Marketplace settings.

The fix is made in the Marketplace rather than in code. He goes to Feature > Add Allow List and adds the domain that serves his quiz app. The guide's diagnostic workflow puts this check first: under "Blank panel, no errors?" it points straight to the domain allowlist.